Someone who referees solutions for a university problem-solving club is tired of reviews that say "looks fine" and miss a false step. She wants to know whether a tool can probe an argument more sharply. Anthropic's math-olympiad plugin for Claude Code uses what its README calls pattern-armed adversarial checks. The verifier does not ask the general question "is this correct?". It asks targeted ones, and the README gives two examples: "does this accidentally prove RH?" and "extract the general lemma, find a 2×2 counterexample". The first tests whether the argument proves more than intended. The second pulls out the general claim that the proof relies on and looks for a small case that breaks it.